A team that builds on Managed Agents and wants Claude's answers tied to exact passages in its documents will not find that feature there, because Managed Agents does not offer it. The route to such answers is the Messages API, where a developer supplies the documents and turns on citations, the Claude Platform feature that links claims to their supporting text.